**Q: Checking before I set this up: for the Rill plugin to run SQL against my project, I need Rill Developer running on my own machine, yes?**

Yes. The Rill plugin from the Claude marketplace connects to a local Rill Developer server through MCP (the Model Context Protocol), and this integration requires a running Rill Developer server on `localhost:9009`. The connection provides three things: live project status, SQL queries and data profiling. Start the Rill Developer server at that address before asking the agent for any of them through MCP. The MCP integration comes in addition to the plugin's eight skills for developing projects in the Rill business intelligence platform.